**Where your own binder targets do not go**

When you move from the public PD-L1 practice target to a protein of your own in the binder-gauntlet skill, the files for that target stay out of the skill's repository. The binder-gauntlet sample README states this as a rule, saying that a user's own target files are never checked in. The repository it refers to is anthropics/life-sciences on GitHub.